An observability startup's incident assistant pulls logs from ten servers, one model turn each, and every raw log lands in the conversation. Token bills are climbing.

Programmatic tool calling on the Claude API fits this problem. With the code execution tool at `code_execution_20260120` or later, Claude writes a script that calls the log tool itself. Tokens drop in three ways. Tool results stay out of Claude's context, which receives only the final code output. Filtering, aggregation and other transformations run as code and use no model tokens. Several calls share one code execution, which carries less overhead than separate model turns. Calling 10 tools directly takes roughly 10 times the tokens of calling them programmatically and returning a summary.

Claude's Python script might look like this, where `fetch_logs` is the developer's tool:

```python
log_text = await fetch_logs({"server_id": "srv-01"})
errors = [line for line in log_text.splitlines() if "ERROR" in line]
for error in errors[-10:]:
    print(error)
```